`<use_animations>` is the motion block of `FRONTEND_AESTHETICS_GUIDE.md`, a prompt guide in Anthropic's archived `riv2025-long-horizon-coding-agent-demo` repository. It directs Claude to add micro-interactions to the generated UI using modern CSS animations, transitions and the Web Animations API. Particular emphasis goes on "a beautifully orchestrated animation when the user first loads the page." The block calls this work a key aspect of success, because the goal is to surprise and delight users when the UI is first revealed.